Four actions requested, two replies sent: that mismatch appears in a wedding venue's Python agent, where Claude Sonnet 5.5 rearranges tables in desktop seating software. The developer had put a `break` in the exception handler.

A processing function for the computer use tool (`computer_toolset_20260801`) returns one `tool_result` for every computer `tool_use` block, whether the action succeeded, failed, or was skipped. A `failed` flag stops execution while the loop keeps answering. `handle_computer_action` below is the developer's dispatcher.

```python
NOT_EXECUTED = "Not executed: an earlier computer action in this turn failed."

tool_results = []
failed = False
for block in response.content:
    if block.type != "tool_use" or block.toolset_name != "computer":
        continue
    result = {"type": "tool_result", "tool_use_id": block.id, "toolset_name": "computer"}
    if failed:
        result["content"] = NOT_EXECUTED
        result["is_error"] = True
    else:
        try:
            result["content"] = handle_computer_action(block.name, block.input)
        except Exception as err:
            result["content"] = f"Error: {err}"
            result["is_error"] = True
            failed = True
    tool_results.append(result)
```